A developer who wants transcript text from a Zoom meeting as people speak, instead of waiting for the meeting to end, first needs Zoom to approve access and must run servers that handle WebSocket connections. Those two conditions come from the AI Companion Integration guide in the partner-built Zoom plugin (anthropics/knowledge-work-plugins). The technology it prescribes for this live transcript streaming is the RTMS SDK, and for complete documentation it sends readers to the same plugin's `rtms` skill.